**Questions and answers: the evergreen estate map**

*What is it?* The evergreen estate map is the second project in "Seven security projects for defenders to start now," written by Anthropic Cybersecurity Lead Michael Moore and published December 18, 2026. It is a complete, current map of an organization's assets, covering anything an attacker could target, use to get in or use to move laterally.

*What goes on it?* Servers and workstations, and also network devices and operational technology (OT) devices. Each entry records what the asset is, who owns it, what it does, what data it holds and how it connects to everything else. For OT, Moore calls the asset inventory guidance from CISA and its partners a good place to start.

*How can a team test its existing inventory?* Moore's first step is to take 10 hosts, services or cloud accounts from last week's alerts and look each one up. The team counts how many are listed, have a current owner, describe the asset's function and show what they connect to.

*What keeps the map current?* Agents maintain it. They can reconcile data from cloud accounts, identity providers, endpoint detection and response (EDR) tools, network scans and code repositories, and add what is learned during investigations.

*Does it require a new product?* No. Moore says an agent can create the map and store it on infrastructure already in place, such as a cloud object store, a git repository or a database. An existing inventory system should cover every asset type in enough detail and be accessible to agents.

*What are the risks?* The map could show an attacker where to go next, so Moore advises securing it, limiting who and what can read it, and keeping a versioned backup copy outside core infrastructure.